**Connectors** and **Plugins** are the two places where Claude Desktop lists a Model Context Protocol (MCP) server when you check its status. Both are reached from the chat input. Click the plus icon there, then look for the server under either heading. Claude Desktop is one of many MCP clients, and these steps describe its interface specifically.